**I'm pretty new to all this. I keep wondering how to get my hometown from Google Maps into Minecraft so I can wander around it. Is that the sort of request Pagespool's plugin is meant for, or is it only for whole cities?**

Your request fits the description closely. Pagespool's Real City Map Design for Minecraft plugin, on the Claude marketplace, includes a component named `real-city-map-design-for-minecraft`. Its description says to use it when a person wants a real town, city, neighborhood, street or landmark in Minecraft, so smaller places such as a single street are named too. It also covers people asking how to bring a real map, Google Maps or OpenStreetMap into the game, and a hometown to walk through is one of the examples given.